`inferenceVertexWorkforceAudience`, `inferenceVertexWorkforceUserProject` and `inferenceVertexWorkforceOidc` are Claude Desktop MDM keys for Vertex Workforce Identity, all added in v1.10628.0 (2026-06-02). The first is a string holding the audience, and the second is a string holding the billing project. The third is an object describing the OIDC (OpenID Connect) identity provider. In JSON they become `audience`, `userProject` and `oidc` under `inference.credential`.

```json
{
  "inference": {
    "credential": {
      "audience": "<string>",
      "userProject": "<string>",
      "oidc": {
        "issuer": "<string>",
        "authorizationUrl": "<string>",
        "tokenUrl": "<string>",
        "clientId": "<string>",
        "scopes": "<string>",
        "redirectPort": "<integer>"
      }
    }
  }
}
```